**Q: I see `anthropic-java-aws` and `anthropic-java-bedrock`, then `anthropic-java-google-cloud` and `anthropic-java-vertex`. Aren't those just renamed duplicates?**

They are four distinct artifacts of the Anthropic Java SDK. `anthropic-java-aws` serves Claude Platform on AWS, and Bedrock has its own artifact, `anthropic-java-bedrock`. On the Google side, `anthropic-java-google-cloud` serves Claude Models on Google Cloud (Anthropic managed) and is in beta, while Vertex is covered by `anthropic-java-vertex`.

Pick by the offering you use, since the cloud vendor's name alone doesn't settle it. A team on Claude Platform on AWS adds `anthropic-java-aws`, and a team on Bedrock adds `anthropic-java-bedrock`. Whichever you choose sits beside `anthropic-java` at the same version, such as `3.24.0`.